An owner reading the weekly growth page from Anthropic's Small Business plugin first meets one sentence on what matters most, titled "Headline." Numbers with comparisons follow under "How growth performed," then themes with verbatim quotes under "What customers said," then observed and dated competitor moves under "What changed around you." The page closes with "Do these three things this week." This five-part, single-page layout is specified by the `marketing-monday` skill.